A developer running a recipe-suggestion site in PHP added OpenTelemetry to see how long each Claude request takes. The site makes one Claude call at startup to warm a suggestion list and only afterwards runs the tracing setup. Later calls show up as spans (records of a single operation), but the startup call is missing.

The cause is ordering. To trace Claude API calls made through the Anthropic PHP SDK (`Anthropic\Client`) with OpenTelemetry, a tracer provider, the object that supplies tracers and passes spans on for export, has to be registered before the first call that should be traced. Moving registration ahead of the startup call fixes it:

```php
Sdk::builder()
    ->setTracerProvider($tracerProvider)
    ->setPropagator(TraceContextPropagator::getInstance())
    ->buildAndRegisterGlobal();

$client = new Client();
// Make the first traced Claude call after this point.
```

Here `$tracerProvider` is an `OpenTelemetry\SDK\Trace\TracerProvider`, and `Sdk` is `OpenTelemetry\SDK\Sdk`.